**Two numbers keep coming up for Access Transparency, 2 hours and 2 business days. Which one is the real delay?**

Both are real, and they measure different things. Access Transparency is the record of people at Anthropic viewing your data, delivered as `anthropic_access` events in the Compliance API Activity Feed.

The 2 hours concern startup: once Access Transparency turns on, it begins recording within 2 hours. The 2 business days concern delivery: an individual event can arrive as late as 2 business days after the access it describes.

As an example, if it turns on at 9:00 on a Monday, recording has begun by 11:00. An access that happens on Tuesday may not appear in the feed until Thursday.